**A link in the Git folder has a strange new name**

During a Code session in Claude Desktop, Ravi's setup script created a link called `hooks` inside his repository's `.git` folder. Moments later the link was missing, and a hidden entry with a long name stood in its place.

Claude Desktop v6.6395.0 (2026-11-17) changed sandboxed shell commands in Code. After each one, a symlink that appeared in a repository's `.git` folder during the session is renamed to `.<name>.claude-sandbox-quarantine-<id>`. If the disk is full or the name is too long, the symlink is deleted instead.

To keep the link, Ravi renames it back once no session uses the repository, filling in the real id:

```bash
mv .git/.hooks.claude-sandbox-quarantine-<id> .git/hooks
```

If he finds no renamed entry, the link may have been deleted for one of those two reasons.